A podcast-editing startup wants its agent to run an in-house audio binary on long recordings. The team builds that binary for ARM machines and isn't sure how large a working set the agent can handle. For a `cloud` environment in Claude Managed Agents (beta), the sandbox is specified as follows:

| Property | Value |
| --- | --- |
| Operating system | Ubuntu 24.04 LTS |
| Architecture | x86_64 (amd64) |
| Memory | Up to 8 GB |
| Disk space | Up to 10 GB |
| Network | `unrestricted` or `limited` |

So the build target is x86_64 on Ubuntu 24.04 LTS, and recordings plus intermediate files need to fit within 10 GB of disk while processing stays within 8 GB of memory. The network mode is set on each environment, so the team chooses it there. Self-hosted sandboxes are not covered by these figures.